**`CLAUDE_CODE_WEB_SEARCH_REFILLS_PER_HOUR`**

`CLAUDE_CODE_WEB_SEARCH_REFILLS_PER_HOUR` changes how fast Claude Code's WebSearch limit refills. On Claude Code v2.1.290 or later, the limit of an interactive terminal session refills at about 100 calls per hour. To use another rate, set the variable to a number of calls per hour, such as `50`:

```bash
export CLAUDE_CODE_WEB_SEARCH_REFILLS_PER_HOUR=50
```